**Can support flip our Anthropic organization over to Claude Models on Google Cloud (Anthropic managed) for us? And what happens to the old one's billing?**

An existing Anthropic organization can't be converted, and that includes one you use with the Claude API directly. The path is a cutover: create a new organization for Claude Models on Google Cloud (Anthropic managed) through its account setup, then move workloads onto it.

Your old organization continues with the billing it has now. Because the two organizations are independent, both can serve traffic at once, which lets you pick the schedule and shift workloads a few at a time. Check the rate limits for Claude Models on Google Cloud (Anthropic managed) before you direct production traffic to the new organization.